**How MCP `headersHelper` runs, by scope, in Claude Code**

MCP `headersHelper` runs under different conditions depending on where it is defined, following a change in Claude Code 2.1.238 on August 20, 2026. A helper from a project `.mcp.json`, a plugin or an agent file began running without inherited credential environment variables. Helpers at user, managed or claude.ai scope began running from the Claude config directory.